While tidying a library's catalogue chatbot, Hanna notices that her Python handler for Claude on Amazon Bedrock copies only the function name and arguments out of each request. She dropped a third value because it looked like a meaningless string.

That value is the `toolUseId`, and it has to be kept. When Claude wants a function run, its assistant message includes a `toolUse` part with three fields: `toolUseId`, `name` and `input`. The `toolUseId` is a unique identifier that Hanna needs when she sends the tool result back to Claude in a ToolResult part. Her handler should save it alongside the other two fields:

```python
parts = response["output"]["message"]["content"]
for part in parts:
    if "toolUse" in part:
        tool_use_id = part["toolUse"]["toolUseId"]
```

Here `response` is the value returned by `client.converse(**params)`. She then uses `tool_use_id` when returning the function's output.